**Q: Isn't talking to Claude by voice a paid-only thing? I'm on Free.**

It isn't limited to paid plans. Claude's voice mode, the feature for spoken conversations with Claude, is included in every plan: Free, Pro, Max, Ultra, Team, and Enterprise. You can use it in Claude Mobile on iOS or Android, in Claude Desktop, and on the web, although it is designed to work best from a phone. Talking with Claude from an Apple Watch is possible too.

One thing to keep in mind is that voice conversations draw on the same usage limits as everything else on your subscription plan, so time spent speaking with Claude counts against your regular Free allowance.